Mei's homemade phone bot tells her that Claude Code wants to write a file, but its message shows no code to quote back. She walks to the terminal hoping to copy one from the dialog, and finds none there either.

Her bot is a Claude Code channel, an MCP server relaying permission prompts (research preview; Team and Enterprise organizations must enable channels). Each permission request carries a `request_id`: five lowercase letters from `a`-`z` without `l`, so it never reads as a `1` or `I` when typed on a phone. Claude Code accepts only a verdict carrying an ID it issued. The local terminal dialog doesn't display the ID, which makes her server's outbound handler the only way to learn it. The fix is to include `request_id` in the outgoing prompt so she can answer `yes <id>` or `no <id>`.